**Q: I just finished setting up Claude Models on Google Cloud (Anthropic managed) and see only one workspace. Can I add more, and can I rename the one I got?**

You can add more, but the one you already have keeps its name. Setup for Claude Models on Google Cloud (Anthropic managed), the Claude API run by Anthropic and reached through your Google Cloud project, creates your Anthropic organization with a single workspace called the Default Workspace. To create others, open the Claude Console and go to **Settings > Workspaces**. That page also lets you rename or archive workspaces, with one exception: the Default Workspace can be neither renamed nor archived. If you want a workspace with a name of your choosing, create a new one there.